**A tutorial uses `claude-sonnet-4-20250514` and my call fails**

*I copied a blog example onto the Claude API. Should I try another 4-series ID with a date in it?*

Choose carefully, because four Claude 4-generation models are retired on Anthropic-operated platforms, yours included:

| Model | Deprecated | Retired |
| --- | --- | --- |
| `claude-sonnet-4-20250514` | April 14, 2026 | June 15, 2026 |
| `claude-opus-4-20250514` | April 14, 2026 | June 15, 2026 |
| `claude-opus-4-1-20250805` | June 5, 2026 | August 5, 2026 |
| `claude-sonnet-4-5-20250929` | September 30, 2026 | November 30, 2026 |

A retired model is unavailable, and the Messages API on the Claude API answers with a 404 `not_found_error`. Switch to an active model such as `claude-sonnet-5-6`. Partner-operated platforms like Amazon Bedrock can differ.